A quality engineer receives a settings file from a colleague at a sister plant. It begins with a `## Plant context` heading, and she drops it into a session of the Claude for Manufacturing plugin with the words "save this as our plant setup."

The `onboarding` skill tells Claude not to save it straight away. First Claude checks the file:

```
plant_setup.py render --profile <file> --out <a new folder>
```

This command refuses rate values and emails. Claude then shows her the profile together with its gaps, and saves it only when she says yes in a later turn, the same way that Step 11 of onboarding writes a profile. Claude asks her only about what the file leaves out.